A craft brewery's recipe-scaling assistant handles grain bills correctly but ignores the hop substitution rules. Those rules sit near the bottom of `hops.md`, and the only pointer to that file is a line inside `ingredients.md`.

The assistant is built on an Agent Skill, a directory whose `SKILL.md` gives Claude instructions and links to further files that Claude reads as needed. The chain of links is the likely cause. When one referenced file points to another, Claude might preview the second with a command such as `head -100` instead of reading it in full, and then work from incomplete information.

The repair is to keep references one level deep, with every reference file linked directly from `SKILL.md`:

```markdown
**Ingredients**: See [ingredients.md](ingredients.md)
**Hop substitutions**: See [hops.md](hops.md)
```

Direct links ensure that Claude reads the complete file when a brewer's question calls for it.